# The variant manifest in claude-for-manufacturing

Anthropic's claude-for-manufacturing plugin, kept in the GitHub repository anthropics/claude-plugins-official, defines the joins between its skills as handoff contracts. A handoff contract is a file that fixes the shape one skill emits and another consumes. The variant manifest is one of these: `design-space-explore` emits it and `trade-study-report` consumes it. It stands at contract version 4. It belongs to no chain, although the two skills relate as producer and consumer in the same way that `breakdown-diagnosis` and `daily-production-report` do in Chain 4.

One constraint shapes the whole contract. `trade-study-report` is document-only, and a person must be able to fill in a manifest by hand when no CAD backend is available at all. Three requirements follow. The manifest is a flat table that a mechanical engineer can complete in a spreadsheet, not a CAD-internal dump. Every CAD-specific field is optional. The consumer may not require anything that only a CAD tool could produce.

The header shows the resulting split between a small required core and the CAD fields around it. Five fields are required:

- `contract_version`, an integer
- `site`, the plant the study belongs to, which a hand-authored manifest still carries
- `study_ref`, which ties the variants to a trade study
- `parameters_varied`, the list of parameters being varied
- `variant_count_confirmed`, a boolean recording whether the engineer approved the variant count before generation

Four fields are optional: `base_model`, which is null for a hand-authored manifest; `cad_backend`, whose values are `fusion` or `none`; `parametric_check`; and `generated_at`, a timestamp with zone or null.